Rafael manages CI jobs on two kinds of runner: some sit behind a proxy and some reach the internet directly. He has been searching the MCP Inspector CLI's options for a proxy switch, and he worries that proxy support might slow the runners that do not need it.

He does not need a switch. The MCP Inspector CLI needs no Inspector-specific flag to use a proxy. For remote HTTP/SSE servers it reads `HTTPS_PROXY` / `HTTP_PROXY` (or their lowercase forms) and exempts hosts in `NO_PROXY`. The proxy agent is loaded lazily, so a run without a proxy pays nothing for the feature.

The same command therefore serves both kinds of runner, and only the environment differs:

```bash
mcp-inspector --cli https://api.example.com/mcp --transport http --method tools/list
```